**"A supplier quote, not awarded"**

"A supplier quote, not awarded" is the citation that the `quote-build` skill uses for a bid that has no selection record. A selection record is written when the buyer states which bid they chose. The supplier-bid contract in Anthropic's claude-for-manufacturing plugin says that such a bid is cited with its date and is not labelled sourced.